**Do I need a separate tool to validate the S3 setup?**

*I got our setup file from a dialog in the Claude Console. Is testing done somewhere else, maybe a script I have to write?*

Go back to the same dialog. For Enterprise Frontier Safeguards (EFS, beta) customer-owned storage on Amazon S3, the **Connect storage** dialog in the Claude Console does two jobs: it gives you the setup file, and it tests your setup. Once the cloud policies, bucket, encryption key, and roles exist, an Organization Admin connects the bucket and runs the test. After the test passes, you can use the bucket in a workspace. Be deliberate about that next step, since the first use ties the bucket, its name, key, and roles to your Anthropic organization, and that tie should be treated as permanent.